`result: "interrupted"` on an outcome, together with an `idle` session, shows that a client paused rubric-graded work in Claude Managed Agents (beta). The session can next take either a conversational message or another `user.define_outcome`. A developer who needs to halt the iterate, grade and revise loop gets this effect, provided the session is not paused at its budget, by sending `user.interrupt`.